Employees want Claude to work with an internal documentation service, but its Model Context Protocol (MCP) server has only a private address. On the Claude Enterprise plan, the company can keep that server where it is, run a small set of Anthropic-published containers in the same network, and list the server as a custom connector in claude.ai. Requests from Claude then pass through those containers to reach the server. This arrangement is called an MCP tunnel. Anthropic must enable it for the organization first, and it isn't offered under some compliance configurations.